**Q: Shopify store. How much history does inventory-planner pull?**

A: At least 90 days of orders, or 400 days if seasonality is in scope. Shopify is the preferred data source for the inventory-planner skill in Anthropic's Small Business plugin, and the skill pulls three kinds of data from it. The first is orders with their line items over that lookback window. The second is inventory levels per variant per location, where a variant is a specific version of a product, such as one size of a shirt. The third is product and variant records, which supply cost, price and vendor.